**My Compliance API activities have both `organization_uuid` and `organization_id`. Which one is the OCSF tenant?**

Use `organization_uuid`. When you map any Security posture activity from the Claude Compliance API to the Open Cybersecurity Schema Framework (OCSF) 1.6.0, it goes to `metadata.tenant_uid`, while `organization_id` goes to `unmapped.organization_id`. Two more fields follow the same copy rule: the activity's `id` becomes `metadata.uid`, and its `type` becomes `metadata.event_code`. All four values are copied unchanged, with no reformatting. The relevant part of a mapped event looks like this, with sample values:

```json
{
  "metadata": {
    "uid": "activity_01Kp5RvNd8Wc3TgMy6BxQf4Z",
    "event_code": "org_security_control_attestation_updated",
    "tenant_uid": "91012d09-e48b-438e-a489-1bebfd8fa6f9"
  },
  "unmapped": {
    "organization_id": "org_01JuY4bkwkH1x4PodBJaWmh2"
  }
}
```